**I keep seeing Fable and Mythos side by side with the same version numbers. How do the two lineups relate?**

They run in parallel. Both Claude Fable and Claude Mythos are current in versions 5.2, 5.1 and 5, and all six models have a 1M-token context window and a 128K-token maximum output.

| Version | Fable | Mythos |
|---|---|---|
| 5.2 | `claude-fable-5-2` | `claude-mythos-5-2` |
| 5.1 | `claude-fable-5-1` | `claude-mythos-5-1` |
| 5 | `claude-fable-5` | `claude-mythos-5` |

Access is where the columns part. The three `claude-mythos-*` models are Active for verified organizations only, and the three Fable models are Active without that condition. At version 5.2 the link is especially close: Claude Mythos 5.2 is the same model as Claude Fable 5.2.